# Why Git commands hit file errors under Claude Code's Bash sandboxing

When Bash sandboxing is on, Claude Code runs Claude's shell commands in a sandbox that restricts where they may write. A write can fail for two reasons: the target lies outside the writable folders, or the target is a protected path such as `.git/config`. The failure surfaces as `Read-only file system`, `Device or resource busy`, or `Operation not permitted`. Git also reports these limits in its own words, and three messages are worth recognizing.

The first is `could not lock config file .git/config`. Commands such as `git config` and `git remote add` write to `.git/config`, and that file is protected. They belong in a terminal outside Claude Code.

The second is `Unable to create '…/index.lock'`. Here the cause can be the starting folder. A session started in a subfolder of a repository can leave the repository's `.git` folder outside the writable folders. Restarting Claude Code at the root of the repository or worktree is the fix.

The third is `unable to unlink old`. During a merge or checkout, the sandbox stopped Git from replacing a file, for example one at a protected path. Git can print the message, switch branches anyway, and leave the blocked file as it was. Recovery happens in a terminal outside Claude Code:

```bash
git status      # look for partially updated files
git stash list  # look for stashed changes
```

After those two checks, finish the merge or checkout in that same terminal.